Kofi maintains the server that collects activity records from Claude's Office add-ins. He set it up to answer the browser's preliminary permission check and is unsure whether that completes the job.

A custom OpenTelemetry collector endpoint for Claude for M365 receives cross-origin requests from users' browsers, so it has CORS requirements on two responses. The `OPTIONS` preflight must return `Access-Control-Allow-Origin` covering `https://pivot.claude.ai`, and `Access-Control-Allow-Headers` covering `Content-Type` plus any headers configured for the export, such as `Authorization`:

```
Access-Control-Allow-Origin: https://pivot.claude.ai
Access-Control-Allow-Headers: Content-Type, Authorization
```

The `POST` response must also return the same `Access-Control-Allow-Origin` header, which is the part Kofi still has to add. Export headers reach every signed-in user's browser. If he runs an OpenTelemetry Collector that makes the authenticated call to his backend, no credential needs to appear in them.